A developer who hears that JWT is deprecated at Zoom may wrongly conclude that Meeting SDK apps no longer need JWT signatures. What was deprecated is the JWT App Type, the app type used for REST API authentication, which migrated to Server-to-Server OAuth. That deprecation leaves the Meeting SDK unaffected: SDK authentication still depends on JWT signatures. The Zoom plugin in Anthropic's knowledge-work-plugins repository ranks this mix-up as the number one cause of confusion in its bot authentication guide.